# Symptoms after an update or configuration change in Claude Desktop on 3P

Administrators of Claude Desktop on 3P (third-party deployments) can match these symptoms to a managed-configuration key.

| Symptom | Key to inspect |
| - | - |
| Devices cannot connect to SSH hosts after an app update | `sshHostProgramsPreinstalled` |
| Code-only users now see the Claude tab | `chatTabEnabled`, `desktopHome` |
| Chats and tasks disappeared | `desktopHome` |
| Replies fail in Code | `claudeCodeProcessWrapperEnabled` |

**Lost SSH connections.** With `sshHostProgramsPreinstalled` on, hosts need each release's programs in `/usr/libexec/claude-desktop-ssh`. Hold app updates until the hosts have them.

**An unexpected Claude tab.** `chatTabEnabled` ("Allow Chat", since 1.13576.0) is deprecated and accepted until December 17, 2026. Past that date it is ignored by releases that follow 4.4212 and its hot fixes, while earlier releases still read it. Set `desktopHome` to `off` to keep those users on Code only. On the newer releases, a device profile made up solely of settings past their deprecation date acts as if it were not installed.

**Missing chats and tasks.** `desktopHome` controls Unified Claude, the combined view of chats and tasks, and accepts `standard` or `off`. Check the spelling: `Standard`, like any unrecognized non-empty value, is read as `off`. Removing the key gives `standard`.

**Failing replies.** When Claude Code starts through the corporate launcher, the launcher should supply a credential, for example `ANTHROPIC_AUTH_TOKEN`, and either keep `ANTHROPIC_BASE_URL` or set the gateway's URL. To stop users from changing the key, set it in the MDM profile and on any bootstrap server named there, and add `disableDeploymentModeChooser` when the profile has more than app-behavior keys.